Ingrid, an endpoint administrator at a shipping insurer, switched off a setting that she expected to stop every server running locally for Claude Desktop on 3P. Afterward, the program from the company's claims add-on was still starting on the adjusters' laptops, while the packaged server in a second add-on was not.

Both add-ons are plugins in the organization plugins directory (`org-plugins/`), and the setting is `isLocalDevMcpEnabled`. Claude Desktop starts a directory plugin's local MCP servers even when `isLocalDevMcpEnabled` is `false`. The exception is servers in `.mcpb` and `.dxt` files, the desktop extension formats, which explains why the second one stayed off.

If Ingrid wants the claims plugin gone, she can remove its folder from `org-plugins/`. Claude Desktop 1.46388.1 or later unregisters each user's copy at the next sync, and earlier versions leave the copy installed.